**Design note: where access records come from in a mixed Claude deployment**

This note covers a team that reaches Claude by several routes and wants to know which ones feed Access Transparency. That feature records views of covered content by Anthropic personnel as `anthropic_access` events on the Compliance API Activity Feed.

**Routes that report to the Compliance API.** Direct Messages API calls to `api.anthropic.com` qualify, and coverage extends to prompts, completions and data placed directly in the inputs. Claude Code sessions that use an API key qualify as Claude API traffic. Claude Platform on AWS also belongs here, so the collector should query the Compliance API and should not search AWS CloudTrail for these events. Claude Models on Google Cloud (Anthropic managed) reports to the Compliance API as well, and the collector needs Google Cloud credentials to read those events.

**Routes that do not.** Amazon Bedrock and Claude Models on Google Cloud (Google managed) are run by partners, so the team refers to each platform's transparency controls. Microsoft Foundry does not offer Access Transparency.

**Start date.** For each organization or workspace, the design records the enablement date as the beginning of dependable coverage and allows for a delay of up to 2 hours before content is covered. Older content still in retention may generate events, but reports should not assume it does.

**Report categories.** The `reason_code` field takes one of four values in a closed set: `safety_review`, `incident_response`, `policy_violation_investigation` and `csae_report`. Anthropic will update its documentation should a new code appear. Views are described by the first two. A usage-policy or safety investigation yields `safety_review`, while an investigation into an incident affecting the organization yields `incident_response`.